**Server-side fallback with Resumable Messages: refusals inside tool calls**

Server-side fallback moves a turn to a fallback model when the requested model refuses. When a Claude API request uses it and also enables Resumable Messages (beta header `resumption-2026-10-08`), a refusal that happens inside a tool call can fall back. The refusal's position within the tool call does not rule out the switch to the fallback model.